**Which imports break in `anthropic` Python SDK 1.x?**

*New to this codebase and asked to prepare it for `anthropic` 1.x. Is there a list of names that no longer import the way they did in 0.x?*

Several exports were renamed or removed. Search for `BetaBase64PDFBlockParam` and `READ_MAX_BYTES`, for `ProxiesTypes` and `Transport` imported from `anthropic`, and for `AsyncTransport` and `ProxiesDict` imported from `anthropic._types`.

Pay attention to where each name comes from. `Transport` is a generic word, and a match imported from some other library is an unrelated use that you should leave untouched. Edit matches in your own code, tests, docs and notebooks, and never modify installed packages or vendored third-party code. With 1.x installed, `pyright` or `mypy` output gives you a second check on the list.